Someone who runs a quinbook ticketing system and wants to work with it through ordinary language can do so from Claude. Bookings, slots, the calendar, contacts, coupons and cart/order operations become tools that Claude can use on the person's behalf. The Claude marketplace listing that provides this plain-language access is the plugin named Quinbook.